**We're moving from the OpenAI Agents SDK to the Claude Agent SDK. Delegating to a subagent is the same thing as a handoff, right? The specialist takes the conversation from there?**

No, control flows differently. In the OpenAI Agents SDK, `handoffs=[specialist]` exposes a `transfer_to_specialist` tool. Once that tool is called, the specialist takes over the conversation and the first agent is done.

In the Claude Agent SDK, the top-level agent acts as an orchestrator. It delegates work to a subagent through the `Agent` tool, gets the subagent's results back and stays in control of the conversation. In an expense app, for example, the orchestrator sends an over-limit claim to an escalation subagent, receives the drafted note to the manager and carries on running afterward.